The 2026 State of AI Agents Report, published by Anthropic, explains why hybrid agent development, which mixes off-the-shelf and custom-built components, dominates. Off-the-shelf agents get teams running quickly but often lack the customization needed for specific workflows or proprietary systems. Fully custom builds offer control and differentiation but require significant engineering investment. Most organizations, the report says, use pre-built agents where they work well and invest development resources only where customization creates meaningful advantage.